**Look-alike platform names: three pairs that treat Claude image input differently**

Several platforms that serve Claude have similar names, and a requirement such as "support AWS" or "support Google Cloud" hides which one is meant. For vision (image input), each pair below differs in a way that affects code. A base64 source is an image encoded and embedded in the request, as opposed to a URL or a Files API `file_id`.

| Pair | What they share | Where they part |
| --- | --- | --- |
| Claude Platform on AWS / Amazon Bedrock | All models, Messages API and Claude Managed Agents | Claude Platform on AWS sits in the Claude API's table with no footnoted restrictions. Amazon Bedrock accepts base64 only. |
| Amazon Bedrock / Amazon Bedrock (bedrock-runtime) | Messages API terms: base64 only, 5 MB per base64-encoded image, lower total request size | Only Amazon Bedrock lists vision in Managed Agents, with base64 sources only. |
| Claude Models on Google Cloud (Anthropic managed) / (Google managed) | All models, Messages API | Anthropic managed adds Managed Agents and has no base64-only note. Google managed is base64 only, with a request size limit lower than the Claude API's. |

Reading the table for agents alone gives a short list. Vision in Managed Agents is available for all models on Claude Platform on AWS, on Amazon Bedrock under its base64 condition, and on the Anthropic-managed Google Cloud offering. The Claude API itself is the fourth member.

When a ticket names only a cloud, ask for the full platform name, including any parenthetical, before deciding how images will be sent or whether an agent is an option.